**I'm new to single-cell deep learning and poking around `model_utils.py` in the scvi-tools skill from Anthropic's bio-research plugin. Which helpers get me from raw data to a trained model?**

Three functions in `scripts/model_utils.py` cover that stretch. `prepare_adata()` does data preparation, which means quality control (QC), selection of highly variable genes (HVGs) and layer setup. `auto_select_model()` suggests the best model. `train_scvi()` does the training, and despite its name it handles two models: it trains either scVI or scANVI. In the skill's model guide, scVI is the unsupervised integration model for single-cell RNA sequencing (scRNA-seq) data, and scANVI is the semi-supervised model for scRNA-seq data that comes with labels.